**Example of `notifications/resources/updated` (MCP 2026-07-28)**

`notifications/resources/updated` looks like this on the wire in the Model Context Protocol (MCP) 2026-07-28 specification:

```json
{
  "jsonrpc": "2.0",
  "method": "notifications/resources/updated",
  "params": {
    "_meta": {
      "io.modelcontextprotocol/subscriptionId": "listen-1"
    },
    "uri": "file:///project/src/main.rs"
  }
}
```

The server is telling the client that the resource at `file:///project/src/main.rs` has changed and may need to be read again. The `_meta` entry places the message in the subscription `listen-1`. A server sends it only for resources the client opted in to with `resourceSubscriptions` in a `subscriptions/listen` request.